The `tres-import-contacts` skill in the TRES Finance plugin for Claude Code picks its batching strategy by import size, because, according to the skill, the TRES API has no bulk endpoint. With fewer than 20 contacts, it fires all name mutations in parallel and then all tag mutations in parallel. Larger imports are processed in batches of 10 parallel calls to avoid overwhelming the API, and progress is shown every 25 contacts, for example "Imported 25/142...".